**Program design toolkit (Claude, Excel)**

A program design toolkit is a multi-sheet Excel workbook that Claude can generate as a complete planning resource for a program. Each sheet works as a standalone tool, and the sheets also connect to one another to form one integrated framework. The format suits people who are launching a workforce reentry program, building an apprenticeship pipeline, or designing skills training for career changers. It guides implementation and helps demonstrate impact to funders.